# Troubleshooting the advisor in Claude Managed Agents

The advisor in Claude Managed Agents (beta) is a model that a session's primary thread consults for guidance. It is set in the agent's `multiagent` block.

**The advisor is missing from `list_agents`, and `send_to_agent` can't message it.**
This is expected. `send_to_agent` sends follow-up messages to subagents, and the advisor isn't one, which also explains why `list_agents` omits it.

**A subagent never gets advice.**
Subagents can't consult the advisor. The primary thread is the only one that can, so plan for consultations to happen there.

**The thread list has entries that don't match any subagent.**
Inspect the `agent` field. A value shaped like `{"type": "advisor", "model": ...}`, holding your configured model, marks an advisor thread, and `parent_thread_id` will point to the primary thread. If your code counts threads against the 25-child-thread limit, skip these, since they are exempt from it.

**Moving an advisor-only agent to `multiagent_20261001` returns a 400 error.**
Check whether the request disables `subagents.inline_agents` (the setting that lets an agent define subagents itself) without listing any agents. That combination fails. For an agent with an advisor and no subagents, disable `subagents` itself:

```json
{
  "multiagent": {
    "type": "multiagent_20261001",
    "subagents": { "type": "disabled" },
    "advisor": { "type": "enabled", "model": "claude-opus-5-6" }
  }
}
```

**The advisor can't be set up on Amazon Bedrock.**
Amazon Bedrock has no advisor models for Managed Agents. The `multiagent` block there accepts `coordinator` alone, so the `multiagent_20261001` body above can't be used on that platform either.